Triaging a demand letter takes context that the letter does not contain: which matters the company already has, how it calibrates risk, whether the sender is a frequent adversary, and what its house tone and response defaults are. In Anthropic's claude-for-legal litigation-legal plugin, that context lives under `~/.claude/plugins/config/claude-for-legal/litigation-legal/`. Existing matters come from `matters/_log.yaml`, while `CLAUDE.md` holds the risk calibration used to assess merit, the landscape, and the demand-letter practice. Claude is told to load both, alongside the incoming document, by the `/demand-received` skill.